EFS, short for Enterprise Frontier Safeguards and currently in beta, must never receive protected health information (PHI). The service is not HIPAA-eligible, and a customer's Business Associate Agreement (BAA) does not cover it, so PHI must stay out of any workspace that uses EFS. On Claude Platform, accepting the terms grants EFS access solely to organizations that don't process PHI. Having a BAA with Anthropic leaves that restriction in place.